Step 4 of the clinical-trial-protocol skill (Anthropic's anthropics/healthcare repository) has a prompt for continuous primary endpoints, meaning those measured as a mean change or score change. Claude is to ask the user for three inputs: the expected effect size, defined as the mean difference between groups; the expected standard deviation; and the study design. The prompt displays values from similar trials, for example "5 mmHg reduction expected", which the user can confirm or replace.